To read a Connector by ID through the Claude API, the calling key needs one of three scopes. `read:connectors` and `read:org_audit` work on an Admin API key. `read:compliance_org_data` works on a Compliance Access Key, with the condition that the Compliance API is enabled; when it is not, the scope is not accepted. These are the credentials for the Get Connector endpoint, `GET /v1/organizations/connectors/{connector_id}`. It is a beta endpoint for Claude Enterprise organizations only, closed to HIPAA-readiness-enabled and Claude Platform (Claude Console) organizations.